**Claude Code's startup error lists three possible credentials and doesn't say which one I have. Am I supposed to guess?**

No. That wording belongs to Claude Code v2.1.261 through v2.1.283, where the Cloud gateway startup message listed the possibilities without naming the configured credential. It began:

```text
Administrator policy requires a Cloud gateway sign-in on this machine; the Anthropic-issued credential configured here (ANTHROPIC_API_KEY, ANTHROPIC_AUTH_TOKEN, or apiKeyHelper) is not used.
```

If you can't tell which credential to remove, update to v2.1.284 or later and start `claude` again. The newer message identifies the credential the session is configured with, says where it's set, and gives the step that removes it, so you can move on to the gateway sign-in your administrator's policy requires.